**`file.sensitivity_labels` in an Inference hooks file frame**

`file.sensitivity_labels` is the object in a file frame that reports Microsoft Purview sensitivity labels (MIP labels). A file frame is the request Anthropic sends to a Claude Enterprise organization's AI security server when a member uploads a file covered by a file check (beta). The object's `type` is `found`, `unreadable`, `not_applicable`, or `not_checked`. With `found`, a `labels` list holds 0 to 16 labels in no set order, and an empty list means Anthropic found no label. A `reason` field comes only with `unreadable` and `not_checked`.

```json
"sensitivity_labels": { "type": "found", "labels": [] }
```